A retired schoolteacher keeps a notebook listing which companies hold things he has written and for how long. After completing a research interview with Claude on his Free plan in December 2025, he added a row and left the "kept until" column blank because he did not know the figure.

The interview came from Anthropic Interviewer, the research survey tool that runs on Claude Free, Pro and Max. Anthropic stores the contents of an interview completed in December 2025 in its secured back-end for up to 5 years. The entry for his notebook is "up to 5 years," which is a maximum period. That figure belongs to December 2025 sessions; Anthropic describes sessions completed after March 23, 2026 separately.